Suppose a Claude API request turns thinking off and also asks for `max` or `xhigh` effort. Claude Opus 5, Claude Sonnet 5.5 and Claude Haiku 5.5 all refuse that pairing, so one of the two settings must give way: either `output_config.effort` drops to `high`, or the request moves to adaptive thinking. The 400 response that signals this conflict reads "output_config.effort '{level}' is not supported when thinking is disabled on this model. Use effort 'high' or below, or enable thinking."